Over a year, Benedikt has piled plugins, a custom theme, and several tool servers onto Claude Code. To try it plain, he's been renaming folders by hand and renaming them back afterward.

One flag replaces that routine:

```bash
claude --safe-mode
```

Safe mode starts a session with his customizations disabled. The list includes `CLAUDE.md`, skills, plugins, hooks, MCP servers, custom commands and agents, custom output styles, and custom keybindings. Auto memory, workflows, custom themes, LSP servers, and status line and file-suggestion commands are off as well.

The session remains usable, because authentication, model selection, built-in tools, and permissions all behave normally. Benedikt can pick a model and work under his usual permission rules. On his employer's machine, where the organization manages Claude Code, some managed configuration, such as the policy in managed settings, stays on in safe mode.